"n/a — ledger unavailable" is the label that the business-pulse skill in Anthropic's Small Business plugin puts on the entire Cash section of its report when the connected accounting ledger cannot provide a cash figure. Three conditions trigger it: the ledger's cash read returns an error, it returns an empty response, or it reports a "not connected" state. The skill tells Claude to name which ledger was unavailable, continue with the rest of the pulse, and not retry the call.